The generator, in Claude Platform's eval health checklist, is the pipeline that produces an eval's test cases, and it is where repairs to generated cases belong. Flaws in the pipeline's output are symptoms of something wrong upstream. Patching a bad item on its own leaves its siblings, the other cases carrying the same bug, in the set. The prescribed procedure has two steps: adjust the generator, then regenerate the cases. The checklist's heading for this is "fix the generator, not the filter."